Making review mandatory before Claude's code gets merged is a job for the repository's branch protection and required checks when Claude works through Claude Tag in Slack. Admins sometimes expect Anthropic's code review plugin to enforce this, since it looks for injection, cross-site scripting, and hardcoded secrets in Claude's changes. That plugin, **Security Guidance**, only raises problems and proposes fixes; it cannot hold back a commit or a push, which is why the merge requirement has to live in the repository's own settings.